The `agent` parameter of the Claude API's Update Deployment endpoint (`POST /v1/deployments/{deployment_id}`, beta) names the agent that a Claude Managed Agents deployment runs. It takes two forms. An agent ID string re-pins the deployment to the latest version of that agent:

```json
{"agent": "agent_011CZkYpogX7uDKUyvBTophP"}
```

The other form is an `agent` object, of type `BetaManagedAgentsAgentParams`, with both id and version specified. Omitting `agent` preserves the current setting, and the field cannot be cleared.